**Getting one plugin to every member across Claude's apps**

Suppose a Team or Enterprise plan owner wants everyone in the company to have the same vetted plugin, whether they work in Claude chat on the web, the Chat tab in Claude Desktop, Claude Cowork or Claude Code. A single distribution route reaches all of these places, with Claude Code included for sessions signed in under the same Claude account. It also gives the owner control over which plugins members see and use. That route is a plugin marketplace, and it requires Cowork and Skills to be turned on for the organization.